Helm commands in the Claude Enterprise MCP tunnel leak response assume `values.yaml` and the name `mcp-tunnel` unless a step says otherwise, as in this check of which connect token Secret each pod reads:

```bash
kubectl -n mcp-tunnel get pods -l app.kubernetes.io/instance=mcp-tunnel,app.kubernetes.io/component=gateway \
  -o jsonpath='{..env[?(@.name=="TUNNEL_TOKEN")].valueFrom.secretKeyRef.name}'
```

An install with another install name substitutes that name for `mcp-tunnel` in each step and command. Docker Compose commands run in the install's deployment directory. Argo CD and `kubectl apply` installs, Kustomize included, use the Helm instructions wherever their tool has none.